One way to get a complete Claude API response sooner is to have the model produce less, rather than produce it at a higher rate. Spending fewer tokens on thinking, text and tool calls, and making fewer calls, reduces time to last token (TTLT) but leaves output tokens per second (OTPS) roughly unchanged, and it costs some capability. Under adaptive thinking the amount of reasoning is the model's own decision, which this control steers instead of fixing. The control is effort, set through `output_config.effort`.